**Picking up earlier work with a Managed Agents session**

An application that gives an agent follow-up work later can reuse the original session, because a Claude Managed Agents session (beta) lasts from one interaction to the next. Save the session's ID after creating it. When more work comes up, address that ID with an ordinary `user.message` event, and the idle session continues. Here is the Python form, where `session.id` stands for the saved ID:

```python
client.beta.sessions.events.send(
    session.id,
    events=[
        {
            "type": "user.message",
            "content": [{"type": "text", "text": "Continue with the remaining files."}],
        },
    ],
)
```